# Decision guide: sign-in and user visibility across Claude Desktop on 3P deployments

An administrator planning Claude Desktop on third-party (3P) can work through three questions.

## Will users need an account?

| Deployment | Account |
| - | - |
| Your cloud provider or gateway, configured from MDM, a local file, or a bootstrap server | No Claude account is needed |
| Enterprise Admin Console | Claude account, used to receive settings |
| Claude API | Users can sign in with Claude Console |
| Claude for Government | Claude for Government account |

If users shouldn't have to hold Claude accounts, the first row fits. If settings come from the Enterprise Admin Console, plan for sign-in.

## What will Anthropic receive about the device?

Each installation has a random identifier for the device and OS user account, stored in the `ant-did` file. Going without accounts doesn't stop it from being sent. The app sends it to Anthropic with an organization ID whenever essential or non-essential telemetry is on. Update checks on macOS and Windows send it too, and they continue until auto-updates are turned off. Choosing the Enterprise Admin Console adds usage analytics reports as another carrier.

The provider matters as well. Anthropic can link usage metrics to your organization's workspace if you deploy on Claude Platform on AWS or on Claude Models on Google Cloud (Anthropic managed).

## Do you want to see activity per user?

Use the OpenTelemetry export for that. It identifies the user directly, and it is delivered to a collector that your organization owns, not to Anthropic. The `endUserAttribution` key is the one to look at for user attribution in that export.